**Q: Our team runs Claude Code with Opus 4.6 through Amazon Bedrock. Did auto mode ever come to us, and does it switch itself on?**

A: Yes, in Claude Code 2.1.328. That release added auto mode for Claude Opus 4.6 and Sonnet 4.6 on Amazon Bedrock, Google Cloud's Agent Platform, Microsoft Foundry and the Claude apps gateway. Interactive sessions that have no permission mode set start in auto mode.

The same release changed plan mode and the Bash prompts for Opus 4.6 and Sonnet 4.6 on third-party providers. They now use and offer auto mode, as they do on newer models. The `disableAutoMode` setting turns off both of those behaviors, the one in plan mode and the one in Bash prompts.